Every few seconds, a landscaping firm's quoting tool fetches the list of what its agent has done so far, and the staff watching the screen find the jumps distracting. The developer wants each step to appear as it happens.

Claude Managed Agents streams a session's events over SSE (server-sent events), which replaces the timer. In the Anthropic TypeScript SDK, `@anthropic-ai/sdk`, the call sits under the beta namespace and takes the session ID. The returned stream is read with `for await`, and `event.type` tells the code which kind of event has arrived:

```typescript
const stream = await client.beta.sessions.events.stream(session.id);

for await (const event of stream) {
  switch (event.type) {
    case "agent.message":
      // show the agent's text
      break;
    case "session.status_idle":
      // inspect event.stop_reason.type
      break;
  }
}
```

The stream should be opened before the `user.message` is sent. It can also fail or end early, so the quoting tool reconnects until it reads the status that ends the turn.